`block.type` is the field to branch on when reading a code execution response in the Anthropic Python SDK. Code execution is the Claude Platform server tool that runs Python in a sandbox. Loop over `response.content` and handle three values: `"server_tool_use"` gives the call through `block.name` and `block.input`, `"bash_code_execution_tool_result"` gives sandbox output in `block.content.stdout`, and `"text"` gives the answer in `block.text`.

```python
for block in response.content:
    if block.type == "server_tool_use":
        print(f"Tool call: {block.name} — {block.input}")
    elif block.type == "bash_code_execution_tool_result":
        print(f"stdout: {block.content.stdout}")
    elif block.type == "text":
        print(block.text)
```